Only three Opus versions can reflect on a tool result mid-loop on all of Microsoft Foundry (hosted on Azure), Microsoft Foundry (hosted on Anthropic) and Claude Models on Google Cloud (Google managed): Claude Opus 4.8, 5 and 5.5. The latter two platforms add Claude Opus 4.6, 4.7 and 5.6 as Available, while the Azure-hosted variant does not list them. The capability is interleaved thinking, used through the Messages API.